**Q: Okay, I finally finished putting names next to all the addresses that TRES Finance onboarding exported for me. How do those names get back into TRES?**

They go in through Step 7, Import Contacts, of the `tres-onboarding` skill in the TRES Finance plugin for Claude Code. This step invokes the `tres-import-contacts` skill. It reads your labeled contacts file and imports the address-to-name mappings, meaning each address paired with the name you gave it, into the TRES address book. If you paused the onboarding after the Step 6 export to do the labeling, say something like "continue onboarding" to resume. After the import, one step remains: Step 8, which sets up rollup rules for any high-volume wallets.